**Q: I coach a handful of people and I've been looking at the Fysigo plugin for Claude. My impression is that it only handles workout plans. Is that all it does?**

No, its scope is wider than workout plans. The Claude marketplace listing for Fysigo, a plugin for users aged 18 and over, names these areas:

- training programs
- clients and assignments
- member-entered peptide and supplement logs and schedules
- sleep and recovery
- workout logs
- recipes and products

The listing describes the peptide and supplement logs and schedules as member-entered, meaning the members enter them. All of these areas are reached through the Fysigo MCP connector, which links Claude to the Fysigo app.